**Q: Each of our users has their own credentials for our inference provider, and the settings change a lot. I've been planning dozens of MDM profiles for Claude Desktop. Is there something saner?**

Use a bootstrap server. For Claude Desktop on third-party (3P), the standard app plus a managed configuration that activates third-party inference mode, this delivery model fits when per-user credentials or frequently changing settings would make per-group profiles unwieldy. It also fits organizations that don't use MDM. The server is an HTTPS endpoint that you operate, and it returns each user's configuration at sign-in, keyed to that user. Devices hold only a minimal profile with keys such as `bootstrapUrl`. When you change the server's response, devices pick it up at the next fetch with no profile push.